# Interactive sessions and `claude -p`: questions about broken settings

**Does Claude Code always stop to ask about a broken settings file?**
Only interactive sessions ask. If a user, project or local file holds invalid JSON or a value that fails the schema, an interactive session starts with a Settings Error dialog, where you can get Claude's help fixing the file, exit, or go on without the broken settings. A `claude -p` run has no such dialog.

**What does `claude -p` do instead?**
It leaves out the broken file, or only the broken values, and continues with the remaining settings. The exception is a managed settings document, meaning organization-deployed policy, that can't be parsed.

**How much is lost?**
That depends on what failed. A file that doesn't load contributes nothing: its hooks, permission rules and sandbox settings are all inactive, though environment variables it already set can persist. When only entries are skipped, the other contents of that source remain active.

**Where is the loss reported?**
With the default `text` output format, stderr itemizes what failed to load and what was skipped. `claude doctor` shows the dropped settings after the run.

**Is an unparseable `~/.claude.json` skipped too?**
No. There `claude -p` exits by default, while an interactive session offers to exit so you can fix it, reset to the default configuration, or restore a backup when a usable one is found. A blank file with no backup to restore leads to a start on default settings.

**How are skipped settings brought back?**
Correct every listed problem and start Claude Code again. For SDK inline settings, the ones sent with `applyFlagSettings`, send them again instead.